A media company hosts Claude Managed Agents itself in two places. The video-tagging team gets its models through Google Cloud, and the subtitle team gets them through Microsoft Foundry. Both want agent sessions reviewed for risky behavior and ask what to prepare on the cloud side.

Risk detection in self-hosted Claude Managed Agents supports both providers, each with its own preparation.

For Claude Models on Google Cloud (Google managed), the video team has to allow a value in an organization policy. The policy is:

```
constraints/vertexai.allowedPartnerModelFeatures
```

The value to allow in it is:

```
publishers/anthropic/models/claude-haiku-5-5:structured_outputs
```

For Microsoft Foundry, the subtitle team should compare its deployment's name with the model ID. If the two differ, the team maps the model ID. That step applies only when the names don't match.